`user_logged_out`, `social_login_succeeded`, and `magic_link_login_succeeded` appear on two lists in the Compliance API Activity Feed. They are account-level activities, which have a `null` `organization_id` and are recorded only for members on domains the parent organization has verified. They are also among the types copied to linked organizations. The SSO types differ: `sso_login_*` activities are not account-level, but `sso_login_succeeded` and `sso_login_failed` are copied.